**Tee times written as friendly sentences**

A golf booking assistant's tool answers, "We have 7:10 for forty dollars, also 7:30." Since Claude Sonnet 5.5 began calling it from scripts, prices and times get mixed up.

With programmatic tool calling (code execution tool `code_execution_20260120` or later), Claude's code receives the tool result and deserializes it. Two things make parsing reliable. The tool must return string data that Claude can deserialize, and JSON or another machine-readable format works best:

```json
{
  "role": "user",
  "content": [
    {
      "type": "tool_result",
      "tool_use_id": "toolu_01",
      "content": "[{\"time\": \"07:10\", \"price\": 40}]"
    }
  ]
}
```

The tool description should also document the output format clearly, with structure and field types: "Returns a JSON array of objects with `time` (string, HH:MM) and `price` (number)." The `content` answering a programmatic call must be a string or `text` blocks, and the message may hold only `tool_result` blocks.